A startup is building a tool that drafts visit notes for physical therapy clinics. So far the developer has tested only with fictional patients, and she needs to know how real patient records can be sent to the Claude API.

HIPAA readiness is the Claude API arrangement for organizations that handle protected health information (PHI), which is individually identifiable health information. It takes two things: a signed Business Associate Agreement (BAA) and a HIPAA-enabled organization. With both in place, supported API features can process PHI while supporting the organization's HIPAA compliance. Anthropic's feature eligibility table shows which features are covered.

Eligible organizations can review and execute the BAA and enable HIPAA readiness directly from the Claude Console. The Console serves for that setup only: processing PHI through the Console interface is not covered, so patient records should go through the API.